Section 10.4, Future Use of Stored Specimens and Data, in the guidance of Anthropic's clinical-trial-protocol skill treats consent for future research as optional. The protocol places this consent either in a separate section of the informed consent form (ICF) or on a separate consent form. A participant may agree to the study and decline future use of specimens and data, and declining has no impact on that person's participation in the study.